**Q: Our finance lead wants to know what would make our spend go up or down if we enable Auto in Claude Enterprise. What does it hinge on?**

According to Anthropic, two things determine the cost impact of Auto, the Claude Enterprise model router that launched in beta on December 14, 2026: your organization's mix of work and the models you use today. The router chooses among Claude Haiku 5.5, Sonnet 5.5 and Opus 5.5 according to the task. Organizations with more complex work may see more Opus usage, while those with simpler work may see more Sonnet and Haiku. Each chat session is billed at the standard rate for the model Auto picks.